**Q: I've defined JSON schemas for my Claude tools, and my Java code depends on the model's JSON matching them. Is there a setting for that, or is prompting my only lever?**

Prompting is not the only option. Tool use, the Claude API feature in which the model outputs instructions and parameters for calling your functions, supports a mode called "strict". With strict mode, the JSON that the model outputs follows the JSON schema you supply in the input parameters.

The schema plays two roles here. In tool use generally, the model reads it to work out when and how to use a tool. Strict mode adds that the resulting JSON conforms to it. If you work with the Anthropic Java SDK, the tool and its parameters can also be derived from a Java class.